A product manager at a learning-app company is tired of small features taking most of a month and wants evidence that the schedule can shrink. Anthropic's case study of Super Teacher, which builds an AI tutor for elementary schools, states that Claude reduced development time from weeks to hours for many of the company's projects. The claim is limited to many projects, not all of them. The method is that Claude writes the initial code for educational games and interactive components, and engineers then review it before it is deployed. Founder Tim Novikoff said this kind of acceleration lets the team focus on enhancing the educational experience rather than on the basic implementation.